**Q: My error handler for the Claude Tag Get Bundle call only checks the HTTP status. Is there something more specific to branch on?**

Yes, read `error.details.error_code` in the response body. The Claude API's beta Get Bundle endpoint (`GET /v1/organizations/claude_tag/bundles/{bundle_id}`), which retrieves one named set of Slack access for Claude, puts its specific error code in that field, for example `api_key_scope_missing`. Status alone can't separate these cases, because all of the endpoint's specific codes use HTTP 403. Keep a fallback branch as well: like any method in the Claude API, Get Bundle can also return the general HTTP errors.